Before writing typed data classes for a newsroom's long-form research agent, a developer wants to know what shapes the stronger model's guidance can arrive in. He has seen readable sentences in one test and a long opaque string in another.

Both are successful results of the advisor tool, a Messages API beta (header `advisor-tool-2026-03-01`) in which an executor model consults an advisor model. The `content.type` field of the `advisor_tool_result` block tells them apart. Plaintext advice is the `advisor_result` variant, in `text`:

```json
{"type": "advisor_result", "text": "Verify the timeline first..."}
```

Encrypted advice is the `advisor_redacted_result` variant, in `encrypted_content`:

```json
{"type": "advisor_redacted_result", "encrypted_content": "EqQBCkYIBRgCIiQ5..."}
```

The advisor model determines the variant: `claude-opus-4-8` gives plaintext, and `claude-opus-5-6` gives encrypted advice, which the executor can read but the application can't. His classes should branch on `content.type`. A failed call uses a third type, `advisor_tool_result_error`.